Volunteers at a youth soccer league upload both rulebooks to skim and registration forms to complete. The developer of their `claude-opus-5-5` helper worries that shipping a long form-filling guide will inflate every request. With Agent Skills, which are directories of instructions that Claude opens with bash, an extra file costs no tokens until a task needs it.

Two cases show the difference. Asked only to extract text, Claude reads the `SKILL.md` of a custom `pdf-processing` Skill, decides that no form is involved, and leaves `FORMS.md` unread. Asked to fill out a PDF form with the `pdf` Skill, it reads the main file and then follows the reference inside it:

```
cat /mnt/skills/pdf/SKILL.md
cat /mnt/skills/pdf/forms.md
```

The developer can therefore keep the form guide in its own Markdown file and link to it from `SKILL.md`.